How can `git pull` succeed from a sandbox that holds no GitHub token? In Claude Managed Agents (beta), the request departs the container without the credential, and the `authorization_token` of the `github_repository` resource is added afterwards on Anthropic's side. Pushes and GitHub REST calls aimed at the attached repository take the same route. The component that routes this traffic and injects the token is the Anthropic-side git proxy.